Lena pastes the same standing instructions at the top of every Claude Code conversation, both in her terminal and in her scripts. She wants them built in from launch.

Claude Code provides five CLI flags for customizing the system prompt, and all five work in interactive and non-interactive modes. Four set the text:

- `--system-prompt` replaces the entire default prompt with text.
- `--system-prompt-file` replaces it with a file's contents.
- `--append-system-prompt` appends text to the default prompt.
- `--append-system-prompt-file` appends a file's contents.

The fifth, `--system-prompt-snapshot` (v2.1.257 or later), controls whether a conversation keeps the text it started with.

Lena's rules are additions that already live in a file, so she runs:

```bash
claude --append-system-prompt-file ./style-rules.txt
```

Either replacement flag would drop the whole default prompt, including its tool guidance and safety instructions.